**A record of tool calls that survives reloads**

After a turn ends cleanly, the Chat SDK × Claude Managed Agents quickstart in anthropics/claude-quickstarts leaves a collapsed list of the tools the agent called: names and input hints from `agent.tool_use`, with `agent.tool_result` marking failures. Reloading keeps it although it is never stored, because `/api/history` rebuilds it from the session's event log. Rendering is plain text only, as tool inputs may quote text from pages the agent read. Being an ordinary text post, it appears as a raw fence on non-web adapters, so ports should filter or re-render it. The message is a ```` ```tools ```` fence, handled by `toolsFence` in `src/brief.ts`.